An authentic and empathetic human tone, kept up across a wide range of users, was especially important to the Southeast Asian super-app Grab when it selected a model for merchant conversations. Anthropic's customer case study credits Claude, with no specific version identified, with that ability. Claude now powers Grab's Merchant AI Assistant, the tool that gives business advice to the company's merchant partners.